**FIPS endpoints for Amazon Bedrock in AWS GovCloud**

The FIPS endpoints are the hosts that Claude Code in the terminal must reach when the Enterprise Admin Console connection uses Amazon Bedrock in AWS GovCloud and **Bedrock base URL** is empty. Claude Desktop uses the same endpoints.

```text
bedrock-runtime-fips.<region>.amazonaws.com
bedrock-fips.<region>.amazonaws.com
```

Claude Code versions before 2.1.336 use a different pair, so admins should allow both sets while developers update:

```text
bedrock-runtime.<region>.amazonaws.com
bedrock.<region>.amazonaws.com
```